Incoming hardness verification on a material, a controlled-print process and a calibration alarm that actually fires have one thing in common: each keeps a failure mechanism from reaching a part again. These are the three examples that the root-cause-capa skill in the Claude for Manufacturing plugin gives, in its 8D reference, for the seventh of the eight disciplines in an 8D report. That discipline is D7, "Prevent recurrence", and it covers the system-level change that blocks a whole class of problem from coming back.